**Whole files opened to answer a one-line question**

A Claude Opus 5.6 agent with document tools prints entire manuals to find a single figure. When such over-reading appears in work other than coding, begin the system prompt with:

```text
Keep each tool output small. Use narrow search terms and print only the few lines or the one section you need. Widen only if the first look misses. The reader sees only your final answer, not your research, so anything you found and left out is lost to them.
```

Verify answer quality afterward, because Anthropic saw slightly lower scores on web research and workflow evaluations. Coding agents shouldn't get this prompt for keeping research focused.